A controls engineer tells her manager that connecting Claude to their cloud ERP through its API is a quick job, done once and forgotten. Her manager asks what happens next year.

The Claude for Manufacturing plugin's access ladder gives the repercussion of landing on Tier 3, a custom MCP wrapper built over a documented API: "you now maintain an integration." Vendor API version changes arrive without warning, and the wrapper's surface, the set of entities it exposes, has to be re-tested against them.

The ladder also cautions about the estimate. Tier 3 is where "an afternoon" becomes "a week" if the scope isn't held narrow, and its instruction is to hold it narrow. That means a thin wrapper covering only the entities the plugin's skills actually need, not the whole API, with ongoing maintenance counted as part of the decision.